Suppose an organization attaches an Azure Key Vault key to encrypt certain data that Claude stores, then later wishes it had chosen a key in AWS KMS. It cannot change to the other key, and it cannot take the first one off. The choice therefore has to be settled ahead of attachment. This no-removal, no-replacement rule is among the commitments that come with customer-managed encryption keys (CMEK).